**Since I turned on "Require this organization in Claude Desktop," a consultant says her second organization vanished from the account menu. Is that a bug?**

That's the expected behavior. Once your Enterprise Admin Console has **Require this organization in Claude Desktop** on, a user who is in your organization sees another organization in the Claude Desktop account menu only when that other organization has turned on the same switch. Her second organization likely hasn't.

A second condition applies if you also use **Block other accounts after a member signs in**. While the app runs on your configuration with that block on, the other organization must have **Require this organization in Claude Desktop** on and must also be allowed, for example by being on your **Allowed organizations** list, before it shows in the menu.